Wedding planners use a tool in which one Claude agent splits a job into pieces: venues, caterers and transport each go to a helper. The developer wants advice on when the main agent should hand work off and how to keep the helpers in check.

These helpers are subagents, meaning agents that take on part of a task for a main agent. Three of Anthropic's model-specific prompting guides list them as a topic:

- "Prompting Claude Fable 5.2", which also covers Claude Mythos 5.2, lists subagent delegation.
- "Prompting Claude Opus 5" lists subagent control.
- "Prompting Claude Opus 4.8" lists subagent control.

If the planner runs on Claude Mythos 5.2, the developer reads the Fable 5.2 guide. On Claude Opus 5 or Claude Opus 4.8, the model's own guide is the place to start, followed by the general techniques for current Claude models.